Well-formed input can still be rejected by the Claude Tag API when the operation doesn't apply to that organization, Bundle, workspace or channel. Invalid input is rejected the same way. Examples in a Claude Tag Bundle request include a repository entry that fits none of the repository entry forms, an unknown field sent with plugins, and a new plugin entry that isn't a plugin ID. All of these return `400` without an error code, and the message identifies the thing to fix. The API is a beta for Claude Enterprise organizations only.